# Briefing: what `createMcpHandler` does in the MCP TypeScript SDK v2

**Purpose.** `createMcpHandler`, imported from `@modelcontextprotocol/server`, serves a Model Context Protocol (MCP) server over Streamable HTTP. It takes a factory, meaning a function that builds an `McpServer`, and returns a web-standard handler.

**Mounting on Express.** `toNodeHandler`, from `@modelcontextprotocol/node`, adapts that handler so Express can call it. The complete wiring for a localhost server on port 3000 is five lines:

```typescript
const handler = createMcpHandler(createServer);
const app = createMcpExpressApp();
const nodeHandler = toNodeHandler(handler);
app.all("/mcp", (req, res) => void nodeHandler(req, res, req.body));
app.listen(3000, "127.0.0.1");
```

**Client compatibility.** One factory covers two generations of client. The handler serves clients that speak the 2026-07-28 protocol revision as well as older 2025-era clients, and it keeps no sessions for either group.

**Caller identity.** The handler does not check tokens itself. When `requireBearerAuth` runs ahead of the route and a token passes, the resulting `AuthInfo` object is available in two places. The factory receives it as `createMcpHandler(({ authInfo }) => ...)`, and each tool handler can read it from its context argument as `ctx.http?.authInfo`.

**Point to watch.** A factory can also be served locally with `serveStdio`. On stdio, `ctx.http?.authInfo` is undefined, so a tool handler that runs under both transports will not always have an `AuthInfo` to read.